A vendor privacy reviewer's team has agreed to accept two weeks' warning, instead of a month's, when a vendor adds a subcontractor. She wonders whether updating that number will disturb agreements already on record.

The `customize` skill in the privacy-legal plugin of Anthropic's claude-for-legal repository uses this case as an example of explaining downstream effects. For sub-processor notice going from 30 days to 14 days, it has Claude say: "`/dpa-review` will now flag anything shorter than 14 days as a deviation. Existing DPAs stay as logged." A DPA is a data processing agreement.

A second example concerns data subject access requests (DSARs). When a new DSAR exemption is added to the playbook, `/dsar-response` "will surface this exemption in the assessment step where the facts match." She makes her change by running `/privacy-legal:customize`.